# Worked example: letting one client tool supply URLs to web fetch

A support application sends requests to the Claude Messages API with the `web_fetch_20250910` web fetch tool and two client tools of its own in `tools[]`, named `search_help_center` and `read_forum_post`. The developer wants links returned by `search_help_center` to be fetchable and links returned by `read_forum_post` to be left out.

With no `url_sources` object on the web fetch entry, every source contributes to the set of URLs the tool may fetch, so links from both client tools would count. The setting that separates them is `url_sources.client_tool_results`, which chooses the client tools whose results contribute fetchable URLs. It takes one of four variants, each an object with a `type`:

- `"all"` lets the source contribute in full.
- `"none"` lets the source contribute nothing.
- `"only"` admits the results of the named tools and no others.
- `"except"` admits every result apart from those of the named tools.

The last two carry a `tools` array of tool references. Each reference is an object with `type: "tool_reference"` and a `name` string, which here is a client tool name from `tools[]`.

```json
{
  "type": "web_fetch_20250910",
  "name": "web_fetch",
  "url_sources": {
    "client_tool_results": {
      "type": "only",
      "tools": [
        {"type": "tool_reference", "name": "search_help_center"}
      ]
    }
  }
}
```

An `except` list naming `read_forum_post` gives the same outcome for these two tools. The choice matters once a third client tool is added, because `only` would leave its results out while `except` would let them contribute.